**Where do my files, repos and MCP credentials go in Claude Managed Agents: on the agent or the session?**

They belong with the session, the stateful interaction you create at `/v1/sessions`. A session carries three kinds of things. First come resources, which are files, repos and memory stores attached at startup. Second are vault IDs, which are references to MCP credentials. Third is the conversation, an event stream that flows both in and out.

The agent object at `/v1/agents` covers a different job, defining the model, system prompt, tools, MCP servers and skills. For MCP this means the work is split: the servers are part of the agent's definition, while the vault IDs pointing to credentials are carried by the session.